Tomasz ran a pilot at a shipping company with one shared secret for everyone. Now 400 employees are due to get the app, and he wants each of them to log in with their own Microsoft work account.

In-app Entra ID sign-in, a feature of Claude Desktop on 3P (the desktop app running against a third-party inference provider, here Microsoft Foundry), gives each user their own identity. After registering an application in Microsoft Entra ID, Tomasz distributes two values in the managed configuration:

- `inferenceFoundryTenantId`, the Directory (tenant) ID
- `inferenceFoundryClientId`, the Application (client) ID

With nothing further chosen, users get the default device-code flow, in which they type a short code on Microsoft's sign-in page. If Tomasz prefers the browser flow or the broker flow, he also sets a third key, `inferenceFoundryAuthFlow`, to `browser` or `broker`.